A developer at an architecture firm automates the creation of one Claude workspace per project. She wants each new workspace configured with its storage choice in the same call. Her script uses a Console Admin API key, and an admin has already allowed keys to perform higher-risk requests, but this step remains out of reach.

Setting a workspace's External Storage or human review means sending `inference_data_privacy` in one of these Claude Admin API requests:

```text
POST https://api.anthropic.com/v1/organizations/workspaces
POST https://api.anthropic.com/v1/organizations/workspaces/{workspace_id}
```

This is a sensitive action, and a Console Admin API key can't perform it even when **Allow API keys to perform sensitive actions** is on. The reason is that this key type belongs to no user or service account. She should send an access token with the `org:admin` scope. If her tooling accepts only an API key, a personal key or service account key scoped to the organization is the alternative.